**Schema validation of Claude Code server-managed settings payloads**

Schema validation in Claude Code v2.1.169 or later checks the payload of server-managed settings, the organization configuration fetched from Anthropic's servers. If part of the payload fails, Claude Code surfaces a validation error and applies all remaining valid settings. The security approval dialog, which asks users to approve certain delivered settings, evaluates this salvaged payload. An invalid entry that was stripped out is therefore never shown for approval and never executes.